**Looking up one known session (Python Agent SDK)**

A program that saved a session ID from an earlier run can fetch that session's title, branch and tag directly, with no full scan of the project directory. The Python Agent SDK function for this is `get_session_info()`, a synchronous call that takes the session's UUID. A missing session produces `None`, so test the result before reading its properties. Leaving out `directory`, as below, makes it look through every project directory.

```python
from claude_agent_sdk import get_session_info

info = get_session_info("550e8400-e29b-41d4-a716-446655440000")
if info:
    print(f"{info.summary} (branch: {info.git_branch}, tag: {info.tag})")
```